**Q: I'm new to this and trying to keep the work small. Why is the Claude button on my connector's login page mandatory? It seems redundant if people sign up from inside Claude anyway.**

It's there for returning users. Someone who created an account with your product by choosing Claude as the sign-in option for your MCP connector never set a password with you. When that person comes back and lands on your login page, a password field is no use to them. The Claude button is how they get back into the account, which is why your authorization server's login page has to show it next to your other options.

Signing in with Claude is in beta, and its behavior can change during that period.